Suppose a user asks Claude a research question, Claude runs several searches before answering, and the user then sends a follow-up that needs no new lookup. The follow-up triggers no further search fee, yet its input tokens include material gathered earlier. The reason is how the web search tool on the Claude API is billed: search results are treated as input tokens in subsequent conversation turns, just as they were during the first turn while Claude kept on searching.